A long tool-using turn on Claude Sonnet 4.5 can contain many thinking blocks, and all of them draw on one shared allowance when Claude thinks between tool calls. Because of that sharing, the allowance may be set higher than `max_tokens`, as far as the model's context window. Without interleaving, it has to remain under `max_tokens`, and the API answers an equal or larger value with a 400 error. The allowance is `budget_tokens`, the budget of the deprecated extended thinking setting on Claude Platform.